Citations is a Claude API feature that grounds Claude's answers in documents supplied with a request, returning the exact passages that support each claim. It is available on every Claude model. A developer who wants cited responses therefore has no dedicated citation model to look for: the model already chosen for the application can produce them through the Messages API once citations are enabled on the documents.